**Briefing: the Pyvar Market Risk plugin**

Pyvar Market Risk is a plugin listed in the Claude marketplace on claude.com. Its listing offers 71 market-risk functions and sums them up in a single line: "71 functions: VaR, ES, stress, Greeks, P&L attribution, backtesting, GARCH, FRTB SA/IMA".

Several entries in that line are standard abbreviations from market-risk work. VaR stands for Value at Risk, ES for Expected Shortfall, and P&L for profit and loss. GARCH is a family of volatility models. FRTB is the Fundamental Review of the Trading Book, and SA and IMA are its standardised approach and internal models approach.

Under "What's included", the plugin's listing shows a skill named `pyvar-market-risk`. This skill runs pyvar's 71 market-risk functions on the live pyvar.com API, which is the interface that pyvar exposes to other software.

The skill's description adds detail to the plugin's summary. According to the listing, `pyvar-market-risk` covers three kinds of VaR: historical, parametric and filtered. It also covers Expected Shortfall, stress tests, Greeks (the sensitivities of a position's value to market variables) and P&L attribution. For backtesting, meaning the comparison of a risk model's forecasts with what later happened, the description specifies Basel backtesting and names the traffic light approach as part of it.

The listing carries an "Add to Claude" link that opens in a new tab.